**`cma-server validate-store`: when and where**

`cma-server validate-store` checks a self-hosted Claude Managed Agents server's secret manager setup. Run it ahead of the first start and again whenever a policy changes, always in the server's location and with the server's environment. On Kubernetes that means a Job under the server's service account. The host and Docker Compose forms are:

```bash
# On a host
./cma-server validate-store -config /etc/cma-server/config.yaml

# Docker Compose
docker compose exec cma-server /opt/cma-server/bin/linux_amd64/cma-server validate-store -config /etc/cma-server/config.yaml
```

For Docker Compose on Arm, swap `linux_amd64` for `linux_arm64`.